An IT administrator named Chidi manages model access for a university department through the Claude apps gateway. The department's policy doesn't allow Opus 4.6, and staff are asking which model Claude Desktop will open with after the update to Claude Code 2.1.332.

That release changed the gateway's built-in model list. Sonnet 5.5 replaced Sonnet 4.5 as the second model on the list. Where a policy allows no Opus 4.6, Claude Desktop starts on Sonnet 5.5.

Chidi's policy fits that condition exactly, so he tells staff to expect Sonnet 5.5 at startup with 2.1.332. He also corrects the department's help page, which still named Sonnet 4.5 as the second entry in the Claude apps gateway's built-in list.